The identity provider's JWT (a signed JSON Web Token) is the starting credential in Workload Identity Federation (WIF) for the Claude API. A workload obtains this token from its own provider, and on most platforms it is already within reach: through a Kubernetes projected service-account token, the Google Cloud metadata server, the Azure Instance Metadata Service (IMDS), or the GitHub Actions OIDC endpoint. Inside the token, the `iss` claim names the provider that issued it, while `sub` and the other claims say which specific workload holds it.